Hung connections and exhausted resources are the risk when an MCP request never receives an answer. The Model Context Protocol (MCP) 2026-07-28 specification addresses this by recommending (SHOULD) a timeout on all sent requests. A sender that has seen no success or error response by the end of the period SHOULD give up waiting and cancel. The cancelling step follows the transport: a stdio sender emits a `notifications/cancelled` notification that references the request ID, and a Streamable HTTP sender closes the response stream, which constitutes cancellation.